Operators who handle migrations by hand fix missing risk detection privileges on self-hosted Claude Managed Agents servers in a set order. The startup log shows the need with `lacks privileges` or `could not be checked`. Acting as the database role that owns the tables, run `cma-server migrate`, and finish with a restart of the servers. Before the command runs, name the servers' own role in `CMA_STORE__MIGRATE_GRANT_TO`.